Ravi keeps his catering company's skill folders in S3 and planned to write a script that copies them into each agent sandbox at startup.

An `s3_mount` entry in `skills` replaces that script. With Claude Managed Agents on Amazon Bedrock (beta, `POST /anthropic/v1/agents`), the S3 folder is mounted read-only at `mount_path` each time the session's sandbox starts.

```json
{
  "type": "s3_mount",
  "s3_uri": "s3://catering-assets/skills/",
  "region": "us-east-1",
  "mount_path": "/mnt/skills"
}
```

S3 folders and files must be turned on for the account. Otherwise any request naming the entry fails with a 400 error, and Ravi should ask his AWS contact. The sandbox's execution role must be able to list and read the folder, and that role is not the one in `execution_identity`. The session also needs the `read` tool enabled on its agent and an AgentCore Runtime on platform version V2 whose image can mount S3 folders.